Mei has a list of recorded steps for updating prices in a shop's admin site, each with a screenshot marked where the click landed. She needs text that explains those pictures to Claude.

Anthropic's "Best practices for computer and browser use with Claude" (May 13, 2026) offers a sample function, `generate_playback_context(steps)`, for replaying a recorded demonstration. It returns a `<demonstration_context>` block that numbers the steps and explains that the blue circles are annotations absent from the real interface and from Claude's own screenshots. This shortened version omits the block's closing usage instructions:

```python
def generate_playback_context(steps: list[WorkflowStep]) -> str:
    steps_description = "\n".join(
        f"Step {i+1}: {step.description}"
        for i, step in enumerate(steps)
    )

    return f"""<demonstration_context>
The user has recorded a demonstration showing how to perform this task.

RECORDED STEPS:
{steps_description}

ABOUT THE SCREENSHOTS:
- Each screenshot shows the screen state when an action was taken
- BLUE CIRCLES mark where the user clicked — these are recording annotations
- The blue highlighting is NOT part of the actual interface
- Your own screenshots will NOT have these markers
</demonstration_context>"""
```